`thinking.type.disabled` is the setting named in this 400 error from Claude Opus 5.6:

```text
"thinking.type.disabled" is not supported for this model. Use "thinking.type.adaptive" and to minimize thinking, set "output_config.effort" to "low".
```

The message means that the Messages API request contained `thinking: {"type": "disabled"}`, which Claude Opus 5.6 doesn't support. Code affected by this change comes from Claude Opus 5, 4.8, 4.7, 4.6, 4.5 or 4.1, or from Claude Sonnet 5. Changing the type to `"adaptive"`, or dropping `thinking` (`Thinking` in C# and Go), removes the cause.